Dolores manages the team that keeps a freight company's rating software running. The old system has just been rewritten in a new language, and her question before switching over is simple: does each piece give the same answers as before?

The code-modernization plugin for Claude Code, published in the anthropics/claude-plugins-official repository on GitHub, has a command for this question. `/code-modernization:modernize-verify` re-checks, independently, that the modernized code behaves like the legacy code. Each module receives exactly one verdict: **PROVEN**, **PARTLY PROVEN** or **NOT PROVEN**.

```
/code-modernization:modernize-verify <system> [module]
```

The first argument names the system, whose old code sits in `legacy/$system`. The second is optional. When Dolores names a module, only that one is re-run, though every built module is still judged from its current evidence and never from an earlier run.